Placing people in breakout rooms and then starting those rooms involves three role interfaces in the Zoom Windows Meeting SDK workflow example of the partner-built Zoom plugin for Claude. Preassignment uses Creator (`IBOCreator`) and Data (`IBOData`), passed to a helper along with the user name and room name. Starting uses Admin (`IBOAdmin`).

```cpp
PreassignUser(creator, data, L"Jane", L"Team Beta");
StartBreakoutRooms(admin);
```

The preassignment calls come first and the start call follows. The handler that receives all three pointers and makes these calls is `OnRoomsCreated(IBOCreator* creator, IBOData* data, IBOAdmin* admin)`.